A game studio hosts everything on AWS and is building a story-writing assistant. Writers complain that it loses track of character backstories between sessions, and the team has not yet settled how it will reach Claude from its AWS setup.

For the lost backstories, the memory tool fits: it lets Claude keep notes in files under `/memories` that persist across conversations and read them back when needed. On AWS, three routes offer it through the Messages API: Amazon Bedrock, Amazon Bedrock (bedrock-runtime), and Claude Platform on AWS. On each route the memory tool is available with all models, and its status is stable. The studio can pick any of the three without giving up memory. Its application then runs the file operations that Claude requests, against storage the studio controls, and returns each result in a `tool_result` block.